Dataset operations done through Claude with Voxel51's open-source FiftyOne platform depend on a running server. That server is the FiftyOne MCP Server, whose name is `fiftyone-mcp`. The requirement belongs to the FiftyOne plugin from the Claude plugin marketplace, which needs `fiftyone-mcp` up and running whenever it is asked to operate on datasets.